**Self-test: four Resumable Messages scenarios on Google Cloud**

Resumable Messages are a beta feature (header `resumption-2026-10-08`). When a turn stops early, the response can include a resumption token that lets a follow-up request continue it. Predict each outcome before reading the answer.

**1. A long request on Claude Models on Google Cloud (Anthropic managed) leaves the server timeout at its default. Will it pause at 60 minutes?**
It may never get there. The server timeout, which limits how long the API works on one request, defaults to 60 minutes, but this offering can end a request after 30 minutes. A request that ends that way has no resumption token.

**2. The developer responds with `server_timeout_minutes` set to 30. Is that enough?**
No. For the Anthropic managed offering the value should be from 15 to 29, which gives the turn the chance to pause first. The response can then arrive as a 200 with `stop_reason: "server_timeout"`, and if it has a token, it resumes like a `max_tokens` stop. A token still isn't guaranteed: a compaction request, for example, never gets one.

**3. On Claude Models on Google Cloud (Google managed), a service in project A receives a token and hands it to a worker in project B. Can the worker resume?**
It can't. On this offering a token is scoped to the Google Cloud project, which stands in for the organization and the workspace. Only project A may use it.

**4. Still on the Google managed offering, a team collects unfinished turns and submits their tokens in a Google Cloud batch prediction job. Does it work?**
No. Requests in a batch prediction job can't send a resumption token, and they don't receive one.